Twelve months is the minimum span between release and retirement for one of Anthropic's Opus models: it came out on July 24, 2026, and it cannot be retired before July 24, 2027. A newer model, Claude Opus 5.6, has since become the current Opus, and moving to it is worth considering. The older model remains callable in the meantime, a state labeled Active (legacy). That model is Claude Opus 5.